A consulting firm has built small add-ons for each of its practice areas, and a developer tries to give Claude all 230 at once. The call is rejected with status `400`.

The add-ons are plugins, and the developer is adding them to a Bundle, the container for Claude's instructions, repositories, plugins and credentials, through the Claude Tag API. That API is in beta and open only to Claude Enterprise organizations. Any request that adds a plugin can carry at most 200 distinct IDs in `plugin_ids`. Going over returns the code `plugin_limit_exceeded` in `error.details.error_code`, with this message:

```text
plugin_ids: must hold at most 200 distinct entries when it adds one
```

The limit counts distinct IDs in the request, so 230 different plugins put it 30 over. The developer trims `plugin_ids` to 200 or fewer and resends.